An empty `"properties"` field in a generated JSON schema is one cause of validation errors when using structured outputs with the Claude Java SDK. The SDK builds the schema from your Java classes and requires every class to contribute at least one property. If your classes all have visible members and the error still appears, look for a field declared with the `Map` type, since that type is what leaves `"properties"` empty.